A replacement list that merely leaves out entries from a Claude Tag Bundle's plugins or repositories isn't guaranteed to go through. A possible `403` on such a request goes with using a customer-managed encryption key (CMEK). A `403` with `compliance_configuration_restricted`, which every `POST` gets, marks a restricted compliance configuration like zero data retention. Among organizations with restricted changes, these two kinds can be refused remove-only replacements by the Claude Tag API, which is in beta and limited to Claude Enterprise organizations.